The `output-300k-2026-03-24` beta header allows up to 300k output tokens on the Message Batches API. The models that support it are Claude Opus 5.5, Claude Opus 5, Claude Sonnet 5.5, Claude Sonnet 5, Claude Haiku 5.5, Claude Opus 4.8, Claude Opus 4.7, Claude Opus 4.6 and Claude Sonnet 4.6. Claude Fable 5.1 does not appear in that list; its stated max output is 128K tokens, the synchronous Messages API limit.